**I expected one record per employee from the effective spend limits report, but some people show up two or three times. Duplicates?**

Those aren't duplicates. `GET /v1/organizations/spend_limits/effective`, the Claude API's beta List Effective Spend Limits endpoint for Claude Enterprise organizations, returns one row for each combination of member and period where that member resolves a spend limit. Someone who resolves both a daily and a monthly limit therefore appears twice.

The rows arrive in the `data` array as `BetaSpendSummary` objects, and each has nine fields: `actor`, `amount`, `auto_raise`, `currency`, `period`, `period_to_date_spend`, `scope`, `source` and `spend_limit_id`. Compare `period` across the repeated rows and you'll see that it differs. If you store the results, key them on member plus period.